Each month, Tomás, a finance analyst at a design agency, splits the firm's Claude spending by client in a spreadsheet. Staff keep each client's work in separate project spaces on claude.ai, and he wants the PHP reporting script to do the split for him.

The usage and cost reports fit this job. Anthropic PHP SDK version 1.20.0 (2026-12-10) added filtering and grouping by claude.ai Project to those reports, so the script can narrow results to a Project or break them out per Project.

When one client spans several Projects, Project tags are the better dimension. The same version added support for Project tags in the Admin API, along with filtering and grouping by Project tag in the usage and cost reports. The agency's developer needs version 1.20.0 or later of the PHP SDK for either breakdown.